Turning long files and documents into searchable memory is done in the CoSens plugin for Claude by uploading them to cosens with the tool `document_upload`. The instruction covers authorized files and documents. The skill that directs Claude to make these uploads is named document, and it sits beside recall, remember and workflow.